To pace its traffic, a film subtitling tool counts its calls to Claude and resets the counter at midnight. The counter treats one line of dialogue and a full script as equal, and it does not notice when an entire season is submitted at once.

A daily call count measures the wrong thing. Claude API rate limits are measured per minute and in two units: requests per minute (RPM) and tokens per minute (TPM). Rate limiting is done with a token bucket algorithm.

The developer should pace by the minute and track tokens as well as requests. The Token Counting API (`POST /v1/messages/count_tokens`) counts the tokens in a message before it is sent, which helps with managing rate limits. The organization's RPM and TPM values depend on its usage tier and are shown at `https://platform.claude.com/spending/rate-limits`.